A bakery chain's shared change log has two entries this week. The Keycloak administrator edited roles for the ingredient-ordering agents, and the operator plans to upgrade the self-hosted Claude Managed Agents deployment whose signed grants the realm accepts. The two changes need different follow-ups.

A change to roles calls for repeating the role removal test: for each role, remove only it from the test agent's user, call a tool that needs it, and look for `did not accept` in the session's deployment log.

The upgrade matters if it brings a new `sub` or `platform` in the grants. Users' identity provider links store the `sub` as **User ID**, and the client profile limits `platform` to `managed_agents`. Grants fail until the links or the profile are updated, so the operator should tell the administrator before an upgrade.